A build that stops at the following line, while you create a sandbox image for self-hosted Claude Managed Agents workers, means that `d/dumb` is not readable in the directory you named:

```dockerfile
RUN test -r /etc/terminfo/d/dumb
```

That file is the terminal description that the worker's `bash` needs. `/etc/terminfo` is correct on Alpine with `bash` installed. On a different base, Debian or Ubuntu for example, look in `/lib/terminfo` and `/usr/share/terminfo` and use the one that has it. Put that directory in the `RUN test -r` line and, identically, in `TERMINFO`.